# Decision guide: should you turn on `autoMode.classifyAllShell`?

Claude Code's auto mode replaces routine permission prompts with a classifier that reviews tool calls. Allow rules, the patterns in `permissions.allow` that approve a command in advance, interact with that classifier in a way you can choose.

**The default.** Broad allow rules such as `Bash(*)` are dropped in auto mode. Narrow Bash and PowerShell rules such as `Bash(npm test)` keep working, and Claude Code resolves them ahead of the classifier. The exception is a command that carries per-command allowed domains.

**The alternative.** This setting suspends your Bash and PowerShell allow rules while auto mode is active, and also in plan mode while the classifier is reviewing commands:

```json
{
  "autoMode": {
    "classifyAllShell": true
  }
}
```

| Your situation | Choice | Reason |
|---|---|---|
| Some allow rules match on a prefix and accept arguments you can't predict | Turn it on | A narrow rule can admit a destructive argument, such as an unanticipated script path or flag, that the classifier never sees |
| You trust everything your narrow rules can match | Leave the default | Matching commands are approved without waiting for the classifier |
| Speed of routine commands matters most | Leave the default, and accept the gap above | With the setting on, each command that only an allow rule would have approved waits for a classifier decision, in both auto mode and plan mode |

**Code Mode behaves differently.** In a Code Mode session, commands are run by code, and that code is what the classifier reviews. This stays true with `classifyAllShell` set to `true`. To block one specific tool call made by the code, write a `permissions.deny` rule.